The Activity Feed of Anthropic's Compliance API records who did what and when. Its events cover authentication, chat creation, file uploads, project changes, administrative actions, and similar resource events. It does not capture the prompt text or model responses inside chats or messages. Message bodies and file contents come from the chat, message, and file endpoints, which serve Claude Enterprise content and are called with a Compliance Access Key (a key created in claude.ai) that carries the `read:compliance_user_data` scope.